Hannah is adding a "Disconnect Zoom" button to her fitness-class booking site and wants it to cut off access on Zoom's side too. The partner-built Zoom plugin's token-lifecycle guide shows explicit revocation: a form-encoded POST to `https://zoom.us/oauth/revoke` with `token` set to the access token, authenticated with a Basic header built from the base64-encoded `CLIENT_ID:CLIENT_SECRET`. The guide's example then deletes the user's stored tokens from the database, since they no longer work:

```javascript
await axios.post(
  'https://zoom.us/oauth/revoke',
  qs.stringify({ token: access_token }),
  {
    headers: {
      'Authorization': `Basic ${Buffer.from(
        `${CLIENT_ID}:${CLIENT_SECRET}`
      ).toString('base64')}`,
      'Content-Type': 'application/x-www-form-urlencoded'
    }
  }
);

await deleteUserTokens(userId);
```

The tokens become invalid immediately after the call.